An admin who tries to give an MCP server a static key through an `X-API-Key` or `Authorization` header finds that the Enterprise Admin Console refuses it as credential-like. The console's suggested alternative, a headers helper script, causes the Claude for Microsoft 365 add-in to drop the server. No supported route exists for a fixed key or token when members sign in through the console, so a server that requires a credential should be set up with OAuth sign-in.